The Optimization Function Selection skill in the bio-research plugin of Anthropic's knowledge-work-plugins repository defines three main frameworks for evaluating a project, each built on two axes. Basic Science pairs "How much did we learn?" with "How general/fundamental is the object of study?" Technology Development pairs "How widely will it be used?" with "How critical is it for the application?" Typical Invention/Application pairs "How much good?" with "For how many people?"